**Decision guide: does a task fall within Desktop Commander's listed scope?**

Someone browsing the Claude plugin marketplace on claude.com can check a task against the Desktop Commander listing with two questions. Desktop Commander is a plugin that the listing presents as an MCP (Model Context Protocol) server, and its short description supplies the answers.

**Question 1: What kind of work is it?**

Desktop Commander is described as serving terminal commands, process management, and file operations. A task that involves running a command in a terminal matches the first of these. Work on processes matches the second, and work on files matches the third. For a file task, continue to the next question.

**Question 2: What kind of file is involved?**

According to the marketplace listing, the plugin's file operations extend across text, code, PDF, DOCX, Excel, images, and structured data. The examples below show how some everyday files line up with those names.

| File in the task | Matching entry in the listing |
|---|---|
| Plain notes | text |
| A program's source file | code |
| A report saved as a PDF | PDF |
| A letter saved as a DOCX file | DOCX |
| An Excel workbook | Excel |
| A screenshot | images |
| A file of organized records | structured data |

**Reading the result**

A match means that the listing names the category. It does not settle which operations Desktop Commander supports on a given file, because the description stops at the category level. A file type outside the seven entries is simply not mentioned there. For a closer look, the Desktop Commander page offers a "View source" link under "Plugin source".